**Q: The C# MCP weather server calls `client.ReadJsonDocumentAsync(...)`. Is that built into `HttpClient`?**

No, you write it yourself. The Model Context Protocol (MCP) quickstart defines it as an extension method to simplify JSON request handling:

```csharp
using System.Text.Json;

internal static class HttpClientExt
{
    public static async Task<JsonDocument> ReadJsonDocumentAsync(this HttpClient client, string requestUri)
    {
        using var response = await client.GetAsync(requestUri);
        response.EnsureSuccessStatusCode();
        return await JsonDocument.ParseAsync(await response.Content.ReadAsStreamAsync());
    }
}
```

It works in three steps. `GetAsync` requests the URI, `EnsureSuccessStatusCode()` checks the response status, and `JsonDocument.ParseAsync` parses the content stream into the `JsonDocument` that is returned. Add this class to your project so the weather tools can use it against the National Weather Service API.